**Who decides an action in auto mode**

In Claude Code's auto mode, an action that needs review can be judged without Claude Code sending a separate request to a classifier model. The request for a check instead travels within the model requests the session is already making, and the server evaluates the action. When the server handles the review this way, the outcome for the action follows the server's verdict. This arrangement is called server-side classifier review.